**Q: Every time Claude Desktop updates, our staff get a "What's new" pop-up and tips about new features. Can I turn those off for everyone? We run Claude Desktop on 3P.**

Yes. Set the managed-configuration key `disableFeatureDiscovery` to `true`. The app labels it "Hide feature announcements". It is a boolean that defaults to `false`, and Claude Desktop on 3P has supported it since version 1.21459.0.

```json
{ "disableFeatureDiscovery": true }
```

With the key on, two kinds of unprompted announcement disappear: the "What's new" nudge that follows an update, and the new-feature tips. Release notes are not removed, so anyone who wants to see what changed can still open them. One side effect to plan for: Claude Desktop also skips the first-start question about a new user's role and the guided setup that follows it.